A developer who wants a Sonnet model that can switch effort mid-conversation on Bedrock has one option, reached through Amazon Bedrock (`bedrock-runtime`). The separate Amazon Bedrock list holds only Claude Fable 5.1, Claude Mythos 5.1 and Claude Opus 5.5, and it is the sole list that omits this model. Both Microsoft Foundry hostings, Google Cloud, Claude Platform on AWS and the Claude API support it too. That model is Claude Sonnet 5.6, using the Messages API beta named per-message effort.